**Q: I'm new to this and just want something I can paste into a terminal. How do I check what credentials a Claude Tag Bundle has?**

Set two environment variables first: `BUNDLE_ID` with the Bundle's identifier (it begins with `capp_`) and `ANTHROPIC_API_KEY` with your key. Then run this curl command against the Claude API's beta List Bundle Credentials endpoint:

```bash
curl https://api.anthropic.com/v1/organizations/claude_tag/bundles/$BUNDLE_ID/credentials \
    -H 'anthropic-version: 2026-10-21' \
    -H 'anthropic-beta: experimental-claude-tag-2026-10-21' \
    -H "Authorization: Bearer $ANTHROPIC_API_KEY"
```

The key travels as a bearer token in the `Authorization` header, and the double quotes on that line let the shell expand the variable. With no query parameters, you get a page of up to 20 credentials, newest first and without secrets.